Claude Duet for Mac downloads updates by itself and usually installs them when the user quits. Choosing Claude Duet > Check for Updates checks right away. If the Mac account isn't an administrator and the app is in Applications, the user clicks "Install Update" when asked, enters an administrator's password, and clicks "Install and Relaunch" if that prompt appears. An alert reading "Can't update on this Mac" contains a message to follow. Where the organization manages updates, the user asks their admin.